**Do I have to re-mark every user profile when the ZDR eligibility list gets a new version?**

*I'm building a job that resends all our `efs_edc_20261119` marks whenever the `elst_` ID changes, since I figure the old ones go stale. Sensible?*

That job isn't needed. A mark is the entry in a Claude Platform user profile's `policy_attestations` recording that an end customer is eligible for zero data retention (ZDR). Marks you've already made are unaffected when Anthropic publishes a new version of its eligibility list, and equally unaffected when it retires a version. There's nothing to resend. Versions matter for new marks: use the new file for end customers you haven't marked yet, since a retired version's ID returns a `400` error.